The claude.com changelog carries an entry dated Dec 2, 2026, titled "People you share Claude Docs with can now export them." It files the entry with Product set to Claude and Feature set to Artifacts. The entry covers the change that lets recipients of shared Claude Docs export most of them at any access level.